**A blog post insists that 8,192-token outputs on Claude Sonnet 3.5 never worked without a special beta header. Is that accurate?**

That was true only for a short period. The header in question is `anthropic-beta: max-tokens-3-5-sonnet-2024-07-15`, introduced on July 15, 2024 to allow outputs up to 8,192 tokens from Claude Sonnet 3.5. On August 19, 2024, Anthropic took those 8,192-token outputs out of beta, and from then on they no longer required the `max-tokens-3-5-sonnet-2024-07-15` header. The post matches how things stood between those two dates. For any Claude Sonnet 3.5 request made after August 19, 2024, its claim is out of date.